Ingrid reviews teammates' Claude Code slash command files at a logistics startup and is tired of spotting the same structural slips by eye. She wants one script that fails on them.

The command-development skill in the plugin-dev plugin (Anthropic's claude-plugins-official repository) supplies an example, `validate-command.sh`, in `testing-strategies.md`. It takes the command file as its first argument and exits with status 1 if the file doesn't exist, lacks a `.md` extension, or is empty.

Frontmatter, the optional YAML settings block, is checked only when the first line starts with `---`. In that case the first 50 lines must hold exactly 2 markers:

```bash
if head -n 1 "$COMMAND_FILE" | grep -q "^---"; then
  # Count frontmatter markers
  MARKERS=$(head -n 50 "$COMMAND_FILE" | grep -c "^---")
  if [ "$MARKERS" -ne 2 ]; then
    echo "ERROR: Invalid YAML frontmatter (need exactly 2 '---' markers)"
    exit 1
  fi
  echo "✓ YAML frontmatter syntax valid"
fi
```

Files without frontmatter skip this step.